A customer-support console logs every Claude Managed Agents stream event under its `id` and sorts by `processed_at`. Once the developer enables text that appears during generation, some incoming events have neither field, and the logger breaks.

Those are the `event_start` and `event_delta` events of live previews. They have no `id` or `processed_at` of their own. The only identifier they carry is the `id` of the event they preview, and it always lines up in three places: `event_start.event.id`, every `event_delta.event_id`, and the `id` of the buffered event that arrives when the model request finishes.

The console should handle the two preview types separately from its log. It can use the shared value, such as `sevt_01abc...`, to attach fragments to the right reply and then to match the buffered `agent.message` with the preview that it replaces.